Sometimes the Security posture endpoint of the Compliance API shows an attestation for which your SIEM (security information and event management) store holds no activity. At other times the store holds an activity that the endpoint's response does not reflect. The daily comparison of the two needs a stand-in for the missing half, and that stand-in is called a placeholder. It does not go in with the activities you stored from the Activity Feed: hold it separately from them.